**`client.beta().sessions().events()` in the Rust SDK**

`client.beta().sessions().events()` returns the events handle for Claude Managed Agents sessions (beta) in the Rust SDK. Its types are in `anthropic::types::beta::sessions::events`:

- `BetaManagedAgentsStreamSessionEvents`: events read from the stream
- `BetaManagedAgentsEventParams`: events that you send
- `BetaManagedAgentsAgentEvaluatedPermission`: the permission on a tool call
- `BetaManagedAgentsUserToolConfirmationResult`: your allow or deny decision
- `EventSendParams`: the parameters of a send request

Methods under `client.beta()` add their beta header themselves. Among the cloud platforms' clients, only `platforms::aws` and `platforms::google_cloud` have these methods.

```rust
let events = client.beta().sessions().events();
```